**Q: Just hacking on my laptop. What's the recommended way to authenticate to the Claude API?**

Use CLI sign-in. Install Anthropic's `ant` command-line tool and run:

```bash
ant auth login
```

Among the authentication methods for Claude Console accounts, this is the one meant for day-to-day work on your own computer. Two properties define it. First, requests are made as you: the API identifies you personally as the caller, and no service account is involved. Second, the sign-in is scoped to a single workspace in your organization, the one you select while signing in.

What you receive is a short-lived access token kept on your machine, so you don't need to create a key or paste one anywhere before running code locally.